**My signature check on Access Transparency checkpoints fails every time. I decode the signature line and hand the whole thing to the verify call. What am I missing?**

The decoded bytes are not all signature. On a checkpoint from the Access Transparency transparency log (beta), the first 4 decoded bytes identify the signing key, and only what follows them goes to the verify call.

For each required key, pick the signature line that meets two tests: it is named for your organization's origin (`axt.anthropic.com/<your organization UUID>`), and its first 4 decoded bytes equal that key's `key_hash`. Strip those 4 bytes, then verify the remainder with the same key's `public_key`. If a required key has no matching line, reject the newly fetched checkpoint.